Wei teaches new hires at a software agency, and abstract talk about trusted login providers is not landing. He wants a realistic record to put on a slide, with a name and an address his audience will recognize.

The example response of the Claude API's Get Federation Issuer endpoint, `GET /v1/organizations/federation_issuers/{federation_issuer_id}`, supplies one. A federation issuer is a registered external OIDC identity provider, and the example issuer has these values:

```json
"id": "fdis_01SDCCSbTxrXDpWc1phhtcfK",
"issuer_url": "https://token.actions.githubusercontent.com",
"name": "github-actions"
```

Wei uses the slide to explain that `github-actions` is the issuer's `name`, while `https://token.actions.githubusercontent.com` is its `issuer_url`, the value that must match the JWT `iss` claim exactly. He adds that retrieving a real issuer requires an OAuth access token with the `org:admin` scope and that Admin API keys are not accepted.